**Q: What does the README for an anthropics/claude-code-playground entry have to contain, and is there anything to run locally before the pull request?**

The last two items of the repository's pre-flight checklist, `_template/PREFLIGHT.md`, answer both parts. The entry's README must follow the template at `_template/README.md`, name the public model used, and explain how the entry was built. The template's "How it was built" section provides places for the model, the prompts, the transcript and the iterations. As for the local step, the checklist requires that the private repository's pre-flight scan passes locally. Like every other item on the list, these need a clear yes before the pull request is opened, and a contributor who can't give one is told to stop and ask.